**Ten tools, one summary: how big is the gap?**

*My nightly report calls 10 tools, then sorts and totals everything. Does the sorting and totaling burn tokens too if Claude does it in code?*

It doesn't. Under programmatic tool calling on the Claude API, Claude writes a script that runs in a code execution container (`code_execution_20260120` or later). Filtering, aggregation and similar transformations happen in that code and consume no model tokens. Packing several tool calls into a single code execution also carries less overhead than giving each call its own model turn.

For a sense of scale, calling 10 tools directly uses roughly 10 times the tokens of calling them programmatically and returning a summary. Actual savings vary with workload shape, and there is a small fixed overhead for container startup and script generation.